The MCP tools extension of the Slack × Claude Managed Agents quickstart (anthropics/claude-quickstarts) lets the agent act, not only reply, for example through Slack or GitHub MCP. It has three parts. First, `mcp_servers` and `mcp_toolset` are added to the agent definition, `agents/slack-assistant.md`. Second, a `vaults/<name>.yaml` file is added for the credential, which `ant apply` manages from ant 1.34. Finally, `vault_ids` is set on the session.